**Effort (`output_config.effort`) compared with `thinking`**

Effort, set at `output_config.effort` in a Claude API request, governs how much work Claude puts into the entire response. The `thinking` field answers a different question: whether Claude thinks in thinking blocks. Lowering effort reduces cost or latency, and the reduction reaches everything in the response, including the thinking. Raising it is the first step toward more frequent or deeper thinking, and steering thinking from the prompt is the second.

```json
{
  "thinking": {"type": "adaptive"},
  "output_config": {"effort": "low"}
}
```